**A colleague's instructions say my admin's plugins show up right on the Plugins page, but on my Claude Desktop they don't. We're both on Claude for Government. Am I missing something?**

You are probably on an older build, where the path has extra steps. On Claude Desktop versions before 19.9903.0, the administrators' plugins are behind **Discover**, which you select on the Plugins page.

Two more version cut-offs matter:

- Before 18.35363.0, you must also pick the **Organization** tab inside **Discover**.
- Before 2.2553.0, **Discover** goes by the name **Browse**.

Versions before 18.57950.0 also label the sidebar entry **Customize** rather than **Plugins**. Once you find the plugin, open it and click **Add** to install it.